`startup_failure_reason` is a field on the TypeScript Agent SDK's `SDKResultMessage`, typed as `SDKStartupFailureReason`, that states why Claude Code refused to start. Its purpose is to let an application offer the fix instead of a retry. Claude Code sets it on the `error_during_execution` result that it writes before exiting on a known startup failure. That result has zeroed totals, and its `errors` array holds the failure message. The field requires Agent SDK v0.3.274 or later.